**`agent.thinking` as an `event_deltas[]` value**

`agent.thinking` is one of the preview types accepted by the `event_deltas[]` query parameter on the Stream Session Thread Events endpoint of Claude Managed Agents (beta) on Amazon Bedrock. Its preview is start-only: it signals that the agent has begun extended thinking, and the `agent.thinking` event itself concludes it. This differs from `agent.message`, whose preview streams `content_delta` fragments. Like all deltas on this endpoint, it is best-effort.

```
GET /anthropic/v1/sessions/{session_id}/threads/{thread_id}/stream?event_deltas[]=agent.thinking
```